Writing a Slack message that is correctly formatted and does its job takes knowledge of mrkdwn, Slack's own markup syntax. Guidance for that task is collected in a skill named `slack-messaging`. Anyone looking for it will find it in the anthropics/knowledge-work-plugins repository on GitHub, at the path `partner-built/slack/skills/slack-messaging/SKILL.md`, inside the partner-built Slack plugin. Its topics include formatting, message structure, thread etiquette and tone.